**Making `available` the default for a marketplace's Plugins**

To give the setting `available` to every Plugin that has no installation setting of its own in one of its marketplaces, a Claude Enterprise organization can run this curl command with an Admin API key scoped to `write:plugins`:

```bash
curl https://api.anthropic.com/v1/organizations/plugin_marketplaces/$MARKETPLACE_ID -H 'Content-Type: application/json' -H 'anthropic-version: 2026-10-21' -H "Authorization: Bearer $ANTHROPIC_API_KEY" -d '{"default_installation_preference": "available"}'
```

A default set this way can later be changed but not removed. The command calls the Claude API's Update Plugin Marketplace endpoint, part of a Plugins API that excludes HIPAA-readiness-enabled and Claude Platform (Claude Console) organizations.